An engineering manager at a logistics company wanted his team to hand some recurring work to an automated agent. His developers had plenty of ideas but kept stalling on the same questions: what should set the work off, what the agent should be given to read, and how to keep it on course.

Those three questions match what a Code w/ Claude 2026 session, "Stop babysitting your agents", promised to teach about Claude Code routines, which the session billed as making Claude Code a proactive teammate. Its description said attendees would watch one routine get built end to end and would learn "the trigger, context, and steering decisions behind any routine." The lesson was framed as covering any routine, not only the demonstrated one, so the manager can have the team watch the session's recording and apply the three decisions to their own.